**Q: How do I give a user access to one Claude Console workspace from Python, then check who's in it?**

Workspace access is handled by `client.organization.workspaces.members` in the Claude Admin API. Call `add` with the workspace ID first, plus `user_id` and `workspace_role`. Call `list` with the workspace ID to see the membership:

```python
import anthropic

client = anthropic.Anthropic()

client.organization.workspaces.members.add(
    "wrkspc_01JwQvzr7rXLA5AGx3HKfFUJ",
    user_id="user_01WxYzAbCdEfGhJkMnPqRsTu",
    workspace_role="workspace_developer",
)

members = client.organization.workspaces.members.list(
    "wrkspc_01JwQvzr7rXLA5AGx3HKfFUJ", limit=10
)
for member in members:
    print(f"{member.user_id}: {member.workspace_role}")
```

Every listed member has `user_id` and `workspace_role`. Since adding changes membership, run this with an `org:admin` access token in `ANTHROPIC_AUTH_TOKEN` and `ANTHROPIC_API_KEY` unset.